After fixing one error by command, a QA engineer wants new errors to start the fix on their own. The server is running on her laptop, and the error tracker has no way to reach it yet.

For the sentry-autofix quickstart in anthropics/claude-quickstarts, she sets up a Sentry webhook. In Sentry, under Settings > Developer Settings, she creates an internal integration, subscribes it to the `issue` resource, and sets its webhook URL to a tunnel that points at port 3000. That is where `npm run dev` listens, at `http://localhost:3000/webhooks/sentry`, and starts a Claude Managed Agents session for each new issue. Sentry signs each delivery with the integration's Client Secret, so she copies that value to `SENTRY_CLIENT_SECRET` in `.env`. The quickstart's `CLAUDE.md` has the full walkthrough.